# Code review: rebuilding history in a Claude API agent loop (Python)

**Submitted code**

```python
serialized = []
for block in response.content:
    if block.type == "text":
        serialized.append({"type": "text", "text": block.text})
    elif block.type == "tool_use":
        serialized.append({"type": "tool_use", "id": block.id,
                           "name": block.name, "input": block.input})
messages.append({"role": "assistant", "content": serialized})
```

**Comment 1: two block types are lost.** The reference loop in the Claude Cookbook context engineering notebook carries four types into the next request: `text`, `tool_use`, `thinking` and `compaction`. This draft handles only the first two. A `thinking` block is copied with its `signature` as well as its `thinking` text. A `compaction` block arrives when compaction, the feature that summarizes a long conversation, has fired, and its `content` is the summary that replaces prior turns. Please add:

```python
    elif block.type == "thinking":
        serialized.append({"type": "thinking", "thinking": block.thinking,
                           "signature": block.signature})
    elif block.type == "compaction":
        serialized.append({"type": "compaction", "content": block.content})
```

**Comment 2: return tool outputs together.** After the assistant message, the reference loop appends a single `user` message that lists one `tool_result` per call, each tied to its call by `tool_use_id`. Memory calls follow the same path. Your application executes them, so a call named `memory` goes to the memory handler and its return value becomes an ordinary result:

```python
tool_results = []
for call in tool_calls:
    if call["name"] == "memory" and memory_handler is not None:
        result = memory_handler.handle(call["input"])
    else:
        result = execute_research_tool(call["name"], call["input"], notes)
    tool_results.append({"type": "tool_result",
                         "tool_use_id": call["id"], "content": result})
messages.append({"role": "user", "content": tool_results})
```

Here `tool_calls` holds the `id`, `name` and `input` of each `tool_use` block, and `execute_research_tool` runs the non-memory tools.

**Comment 3: exit conditions.** Stop when a response has no `tool_use` blocks, since that is the final answer, or when `max_turns` runs out.